# Troubleshooting: an Agent Skills `name` that breaks the rules

**Problem:** The `name` field in a skill's `SKILL.md` frontmatter (the YAML block at the top of the file) does not conform to the Agent Skills format. Work through these checks in order.

**Is the field present?** `name` is one of the two required frontmatter fields, along with `description`. Leaving out `license`, `compatibility`, `metadata` or `allowed-tools` is fine, because those four are optional.

**Does it contain uppercase letters?** `PDF-Processing` is invalid for that reason. The permitted characters are lowercase `a-z`, digits `0-9` and the hyphen. The fix is `pdf-processing`.

**Does a hyphen come first or last?** `-pdf` is invalid because a name cannot start with a hyphen, and a trailing hyphen is ruled out too.

**Are there two hyphens in a row?** `pdf--processing` fails because consecutive hyphens (`--`) are not allowed.

**Is the length in range?** A name must have at least 1 character and at most 64.

**Does it match the directory?** A skill is a directory containing `SKILL.md`, and `name` must equal the name of that parent directory. A well-formed value such as `data-analysis` still breaks the rule if the file sits in a directory called something else.

For comparison, `pdf-processing`, `data-analysis` and `code-review` are all valid values. To rebuild the frontmatter from a known good shape, start from the minimal form, which has only the two required fields between `---` lines:

```markdown
---
name: skill-name
description: A description of what this skill does and when to use it.
---
```

Substitute your directory's name for `skill-name` and write your own description.